Lena, a grants coordinator, tells her office's administrator that she belongs to the organization in Claude for Government but can't get Claude to do any work for her. Her colleagues at the next desks have no trouble, so she has been passing her drafts to them.

The thing to check is whether Lena holds a seat. In Claude for Government, a user with no seat is **Unassigned**, and an Unassigned user has no model access. The one group outside that label is new people from the organization's directory who got no seat because a tier was full; they aren't added to the organization yet. If Lena is Unassigned, an organization owner can choose a seat tier for her, and so can a tenant administrator from the organization's admin view. The chosen tier needs room, since assignments cannot exceed its **Limit**.